**Giving a group fewer models or MCP servers in Claude Desktop 3P**

Cutting down the models or the managed MCP servers that one group sees in Claude Desktop 3P is possible per group, while extending either organization-wide list that way is not. A server missing from the organization-wide list can't be granted to a single group. For models there is another route, because a group with its own connection keeps a separate model list. Both the narrowing and the separate connection are set in the Enterprise Admin Console through the group's permission policy.